**I'm going through the Nimble connector for Claude and want the exact names of the agent-related tools. What are they?**

The Nimble connector, listed in the Claude marketplace for real-time web search and extraction, has nine agent tools:

- nimble_agents_list
- nimble_agents_get
- nimble_agents_run
- nimble_agent_run_async
- nimble_agents_status
- nimble_agents_generate
- nimble_agents_publish
- nimble_agents_update_from_agent
- nimble_agents_update_session

Watch the spelling of one name. Eight of these tools begin with the plural nimble_agents_, while nimble_agent_run_async is listed with the singular "agent". These nine make up half of the 18 tools that the connector provides.